The approval gates of the Claude for Manufacturing `onboarding` skill include limits on gathering information. Claude is told never to pull business data during Step 1, which asks about the plant's systems and tests the four supported connectors. In Step 2, the bulk document drop, it reads only what the user hands over and classifies files before deep-reading them. It never pushes for a deferred answer either, because "I'd have to ask" ends the question.